**Plan: upgrade GKE on Friday, migrate the self-hosted Claude Managed Agents sandboxes to `v1beta1` on Monday. Since both APIs are served in between, the weekend is safe, right?**

Don't count on it. Sandboxes, the pods where a worker runs an agent's shell and file tools, can stop working from the cluster upgrade until the move to Agent Sandbox `v1beta1` ends. Your plan stretches that window across the weekend. From GKE 1.36.3-gke.1767000 up to, but not including, 1.37.2-gke.1325000, both APIs are served, yet unmoved sandboxes can break, so the move should follow immediately.

Rehearse the procedure on a staging cluster first. Then run it in production at a time when few sessions are running.